A warehouse planning app asks Claude for a floor diagram drawn by a remote tool. The developer's code grabs the first item of the response and finds a list of tools there instead of a picture.

With the MCP connector (beta, header `mcp-client-2026-11-21`), which links the Messages API to remote Model Context Protocol (MCP) servers, a response can open with `mcp_tool_listing` blocks that record each server's tools. Position is therefore unreliable. The code should search the response for the block whose `type` is `mcp_tool_result`, which holds the tool's output.

Inside that block's `content`, every picture is a base64 `image` block, and `text` blocks can appear next to it:

```json
{
  "type": "image",
  "source": {
    "type": "base64",
    "media_type": "image/png",
    "data": "iVBORw0KGgoAAAANSUhEUgAA..."
  }
}
```

The app reads the encoded diagram from `source.data` and its format from `source.media_type`.